**I'm new to Claude Code plugins. I installed a few from Anthropic's official marketplace and one from a marketplace I added through claude.ai. Do I need to switch anything on to keep them current?**

Most likely not. A marketplace is the catalog a plugin is installed from, and in Claude Code auto-update starts out enabled for `claude-plugins-official` and the other official marketplace names. Marketplaces added from claude.ai also have it enabled by default. There are two exceptions among the official names: `knowledge-work-plugins` and `first-party-plugins` are not in the on-by-default group. If your plugins came from `claude-plugins-official` or from a marketplace added from claude.ai, they update automatically unless auto-update was turned off for that marketplace. You can change the setting on the **Marketplaces** tab in `/plugin`.